**Q: I switched off usage credits under Organization settings > Usage to stop our Claude Ship spending. That shuts the agents down, doesn't it?**

It doesn't. Although the Claude Ship agents for GitHub pull requests are billed through usage credits, turning those credits off in **Organization settings > Usage** leaves any agent that's on running, and it keeps billing your organization. This applies to Code Review, PR Steward, and Claude Approvals on Team and Enterprise plans.

To stop an agent's charges, turn off the agent itself. If you are shutting down all three, use this order:

1. Claude Approvals
2. PR Steward
3. Code Review

Approvals goes before Code Review because an approval policy can start billed reviews where Code Review is off.